Sam has just taken over a group of families from a retiring colleague. Before his first reviews, he wants to know what the firm's client records will contribute to his prep.

Once identity is confirmed, the pre-meeting skill of Anthropic's Claude for Financial Advisors plugin pulls the household record from the CRM, for example Salesforce, Redtail or Wealthbox. It gathers four kinds of information:

- Notes and insight-type fields, such as freeform notes and comments.
- Household members and key dates: birthdays, RMD age, Medicare eligibility at 65, and Social Security decision points.
- Open tasks and action items, from the structured task list.
- Service history: recent requests, complaints and referrals given.

These feed a prep document that the skill aims to make readable in 10 minutes.